**A check worth running before batch submission**

One stray field in one request is enough to make the Claude API reject a whole batch, valid requests included. Code that assembles batches can guard against this by stripping that field from each request first. Refusals still need handling, and in a batch that means retrying the refused requests, since the API's automatic retry on another model (server-side fallback, in beta) doesn't serve batches. The field to strip is `fallbacks`.